**Q: I've shipped software for years, and my main worry with AI is how far to trust what it generates. Which part of the 4D Framework addresses that?**

Discernment. The 4D Framework for AI Fluency, from Claude Academy's AI Fluency for Builders course, defines it as evaluating what AI gives back before acting on it. The timing is part of the definition: the evaluation comes first, and the action follows.

For builders, concerns about evaluating or trusting what AI produces fall under this competency, so your worry maps to it directly. Discernment works with Description, which is communicating clearly what you need, in the framework's inner loop. That loop guides everyday interactions with AI.